**`--correlation-id <id>` (Claude Code CLI)**

`--correlation-id` passes an ID to the `spawn-runner` hook, which receives it as `CLAUDE_RUNNER_CORRELATION_ID`. It is used with `--environment`, the flag that creates a new cloud session on a self-hosted environment. Claude Code v2.1.328 or later is required.

```bash
claude -p "Run the build" --environment ccpool_abc123 --correlation-id build-4821
```

In this example the hook gets `build-4821` as the value of `CLAUDE_RUNNER_CORRELATION_ID`.